**easel in Claude Code**

easel is a new built-in mod for Claude Code that adds charts. It does two things, according to Anthropic's Claude changelog. It lets a user ask Claude Code for a chart, and it displays charts under metrics results that come from MCP (Model Context Protocol) servers.